**Q: I remember Claude Code asking permission just to run `ls *.ts`. Does a wildcard always trigger a prompt?**

It stopped doing so for read-only commands in Claude Code 2.1.111 (April 16, 2026). That release removed the permission prompt in two cases. The first was read-only bash commands that contain glob patterns, the wildcard file matching in your `ls *.ts` example. The second was commands that start with `cd <project-dir> &&`, where `<project-dir>` is your project directory.

The glob exemption was stated for read-only commands, so having a wildcard isn't what qualifies a command. If you still get a prompt for `ls *.ts`, run `claude --version` to see whether your install predates 2.1.111.